**Quantitative thresholds in financial prompts to Claude**

Quantitative thresholds are explicit numeric criteria, such as revenue growth above 5%, that state what you are looking for in a financial prompt to Claude. They are the fix for ambiguous requests. Terms like "good companies" or "strong performance" mean different things to different analysts, so a prompt that relies on them can produce results that don't match your criteria.